# Retrieval-Augmented Generation with Claude and MongoDB: An Overview

Retrieval-augmented generation (RAG) is a pattern in which an application retrieves relevant material from a knowledge store and gives it to a language model as context for an answer. The Claude Cookbook shows the pattern in a Python notebook titled "How to build a RAG system using Claude and MongoDB", written by Richmond Alake and published on March 6, 2024.

The notebook's product is a chatbot that is prompted to play a venture capital tech analyst. Its knowledge comes from a collection of tech news articles, and the author classes the design as a naive RAG system. The articles belong to the tech-news-embeddings dataset, which is split into Parquet files of approximately 45,000 data points each. The notebook does not load everything: it gathers a subset into one DataFrame called `combined_df`.

Three areas of work make up the tutorial. It starts with the development environment, from installing libraries to configuring a MongoDB database. It moves on to data handling, which includes creating vector search indexes and preparing data for ingestion and query processing. It finishes with generation, where Claude models write precise responses based on the contextual information retrieved from the database.

Access to Claude comes through `anthropic`, Anthropic's official Python library. The tutorial describes it as the entry point to the Claude family of models, which can understand text and images.

A reader who wants to follow along needs three credentials before starting: a Claude API key, a VoyageAI API key and a Hugging Face access token.